**The /design-sync command**

`/design-sync` is the command used to pull a design system into Claude Design:

```
/design-sync
```

Anthropic listed it in the June 17, 2026 beta update as one of the ways to move more easily between design and code. It pairs with another change from that update, under which Claude Design keeps to a user's design system across projects.